**Systematic search through Claude and OpenAlex: do I get a reproducible query?**

Yes. For a systematic search, Claude uses the OpenAlex connector to write the query in OQL, which is OpenAlex's query language. It then previews how many results the query returns along with a sample of them, tightens the query, and hands you the exact query at the end. That final OQL query is what you keep in order to reproduce the search or to cite it. The search runs over OpenAlex, the free, open index of scholarly research maintained by the nonprofit OurResearch.